**Course overview: Claude with Amazon Bedrock on Claude Academy**

Claude Academy, found at academy.claude.com, hosts a course titled "Claude with Amazon Bedrock". After a short course introduction, the material is divided into eight subject modules. They run in this order: working with the API, prompt evaluations, prompt engineering, tool use, Retrieval Augmented Generation, features of Claude, the Model Context Protocol, and agents.

Assessment is spread through the course. There are 8 quizzes in total. Seven of them close a subject module, and the eighth is the final assessment. The course also offers a completion badge.

The seventh module is devoted to the Model Context Protocol, the open standard usually shortened to MCP. It starts by introducing MCP and MCP clients, moves through project setup, and then teaches how to define tools with MCP, use the server inspector, and implement a client. Later lessons cover defining resources, accessing resources, defining prompts, and using prompts in the client. An MCP review comes next, followed by the Quiz on Model Context Protocol. That quiz is number 7 of the 8 and is listed at about 6 minutes.

Once the MCP quiz is done, the course continues into its agents module, whose opening lesson is "Claude Code in action".